**Q: I heard Claude Cowork got folded into Claude and that every plan got the change at once. Is that accurate?**

The part about every plan is mistaken. Anthropic did announce that Claude Cowork is now just Claude, so that users don't have to choose where to get work done. The rollout was staged, though: at the time of the announcement, the update was rolling out to Pro, Max, and Ultra plans, with more plans to follow. Anthropic also said that users on a different plan would be walked through the update in the product, and it described the result as a simpler experience.